**The user speaks while a background job runs**

What to send depends on whether the job has output yet. If it has none, the user's words go to Claude as an ordinary message, which leaves the call open. If it has some, one `user` message carries both, output ahead of text (on Claude Haiku 5.5, send the output alone first). This covers Claude API async tools when Claude has already ended its turn and the application is awaiting a late result for a custom tool call marked `running`.